CLAUDE.md imports in Claude Code, written as `@path/to/import`, follow two rules for resolution. A relative path is resolved against the file that contains the import, not against the working directory. An imported file may itself import other files, recursively, up to a maximum depth of four hops. For example, `@docs/git-instructions.md` is looked up starting from the folder of the file in which that line appears.